**Q: I assumed a usage export from Claude for Government would contain people's actual chats with Claude. Doesn't it?**

It doesn't. Usage exports in Claude for Government, Anthropic's platform for federal and state agencies, are metering data only, meaning measurements of usage and not the conversations themselves. Anthropic says this lets agencies answer ATO (authorization to operate) and IG (inspector general) requests without moving sensitive material. Conversation history is kept elsewhere: it stays local on the agency-managed device. The two kinds of data are separate, with metering figures available through exports and the record of what staff discussed with Claude remaining on the device that the agency manages.